The end-of-session report of the bar-prep-questions skill, in Anthropic's claude-for-legal law-student plugin, has six parts: the score, the missed questions, the 2-3 weak subtopics where misses clustered, the strong subtopics, the pattern versus prior sessions, and a study plan update giving the next scheduled session. The template's example for a subtopic that stays stuck reads: "Hearsay exceptions missed in 3 of last 4 sessions — this is stuck. Route to /law-student:socratic-drill."